**Q: Our code kills a Claude agent after a fixed number of API calls, and users get a blank result. Is that unavoidable?**

No. A cap on calls per task is a crude stop for a loop that never finishes, and the model can't see it, so on its own it ends the task with no answer. Add a last-call message: on the turn before the cap, tell the model that its next call is its last, so it answers instead of being cut off. Keep the cap as the enforced stop and set it above what healthy tasks need. Check the target model's migration guidance first, since some models read application-inserted text inside or straight after a tool result as a possible prompt injection.